A plugin author has an agent named `code-reviewer` and wonders whether a call that spells it with capitals and a space will still find it. He also notices that the files in his plugin's `commands/` folder never show up.

Claude Code 2.1.140 covers both points. The Agent tool's `subagent_type` value, which names the subagent to use, is matched without regard to case or separators. A value of `"Code Reviewer"` resolves to `code-reviewer`.

The missing commands may have this cause: a default component folder such as `commands/` is ignored when `plugin.json` sets the matching key. This used to happen silently. Since 2.1.140, plugins warn about it, and he can see the warning in three places: `/doctor`, `claude plugin list` and `/plugin`.